**Deep mode in the math-olympiad skill**

The Math Olympiad Solver is the skill inside the math-olympiad plugin in Anthropic's GitHub repository anthropics/claude-plugins-official. It solves competition problems such as those from the IMO, Putnam and USAMO, and it checks proofs with adversarial verifier agents. Its standard workflow is called tight-budget: 8 solvers work for about 15 minutes using pure reasoning. When that workflow abstains, meaning it cannot confirm a solution, the skill falls back on deep mode. The skill's reasoning is that such a problem "may need more time, not more capability."

Deep mode replaces the group of solvers with a single focused agent that has unlimited time. Targeted computation is open to it: modular arithmetic checks, small-case enumeration and symbolic verification of identities. Exploratory brute force and unbounded recursion are excluded. The agent does not begin from scratch, because the abstention reason is its starting point. If the verifiers found a specific gap, it starts at that gap. If the solvers never claimed a complete proof, it starts from what they partially proved.

The skill offers an archetype of success. An agent receives the proven-so-far state along with a note such as "one case of Lemma 5 is open," and it finds a 3-line argument that the case split had been obscuring. According to the skill, this often takes under 10 minutes with almost no computation, since deep mode is "about giving the problem sustained attention, not throwing compute at it."

The mode also has outer limits. Open-ended exploration, literature search, looking up solutions and multi-day investigation are not part of it, and the skill assigns them to a different workflow named `math-research`. The deep agent still solves the given problem itself, only without the clock.